`deployment_run.failed` and `deployment.paused` are the pair of webhooks to subscribe to for scheduled runs in Claude Managed Agents (beta). Together they are where you see scheduled runs that fail to start a session. Note that the prefixes differ: one name begins with `deployment_run`, the other with `deployment`. As with any Managed Agents webhook, verify the signature on each delivery.